**Q: While preparing a change to the `anthropic` Ruby gem I noticed the version number appears in several places. Which files are produced by the release process rather than by contributors?**

The CLAUDE.md guide in anthropic-sdk-ruby lists five places that release automation writes:

- `lib/anthropic/version.rb`
- `.release-please-manifest.json`
- the gem's own entry in `Gemfile.lock`
- the version block in `README.md`
- `CHANGELOG.md`

Two of these cover only part of a file. In `Gemfile.lock`, the automated part is the entry for the gem itself. In `README.md`, it is the version block in the installation instructions, which sits between the `x-release-please-start-version` and `x-release-please-end` comments.